**Q: We have IP allowlisting turned on. Does adding the Claude Code self-hosted Agent Proxy change anything there?**

Yes. With IP allowlisting on, add the Agent Proxy's outbound address to your IP allowlist. The proxy, which is in public beta, carries the Anthropic API calls of the self-hosted runners pointed at it and connects to the Anthropic API on port 443, so its outbound address needs an entry. Make sure you enter the outbound address, the one the proxy's traffic leaves from, when you edit the list. This step applies only when IP allowlisting is turned on.